The RTMS data-types reference is a file in the RTMS skill of the partner-built Zoom plugin for Claude, kept in Anthropic's knowledge-work-plugins repository at `partner-built/zoom-plugin/skills/rtms/references/data-types.md`. It calls itself a "Complete reference for all RTMS enums and constants." Among the enums it tabulates are `RTMS_MESSAGE_TYPE` for messages between client and server, `RTMS_EVENT_TYPE` for events, `RTMS_ZCC_VOICE_EVENT_TYPE` for Zoom Contact Center voice events, and `RTMS_STATUS_CODE` for success and error codes.